`ssh seems unable to start it, though Claude can` is a `What failed:` value under **View details** on Claude Desktop's card "Claude's SSH sign-in helper isn't working on this computer". Fix it in the application control policy by allowing `ssh` to start the helper, the program that shows the OpenSSH client's prompts. That program is `claude-ssh-askpass` on macOS and Linux, and on Windows it is the one on the `Not working:` line. Have the user wait until then: each try can send the host empty passwords, which can count toward an account lockout.